**I'm looking at the response from approving a connector request and can't find an `id` field. How am I supposed to refer to this thing later?**

It has no ID of its own. Approve Connector Request in the Claude Admin API returns a `BetaConnectorRequest` object, whose `type` is always `"connector_request"`. The object gathers into one place the requests that the organization's current members made for a single directory connector, so it is addressed by that connector's listing ID, `directory_connector.id` (prefixed `mcpd_`). That same value is the `directory_connector_id` in `POST /v1/organizations/connector_requests/{directory_connector_id}/approve`, so store it as your key for the request. The Connectors API is in beta, requires `anthropic-beta: ce-connectors-2026-09-16`, and is open to Claude Enterprise organizations only.